**Why resending an old refresh token is risky with Claude sign-in**

An app in the sign-in with Claude beta might lose its newest tokens if it sends a refresh token that a response has already replaced. No grace period keeps the earlier value usable. The app should therefore keep only one refresh in flight and use the latest value from then on. The cause is the sign-in rule that each refresh replaces the token: every refresh response brings a new `refresh_token`.